**Measuring use of one shared project**

A sales enablement lead, Carlos, built a claude.ai project for proposal writing and wants to know which colleagues chat in it.

The Claude API's List User Activity endpoint (Claude Enterprise plan, API key with `read:analytics`) can scope its report with a `project_id` filter, using the tagged project id that begins with `claude_proj_`:

```
GET /v1/organizations/analytics/users?filter[]=project_id:{id}
```

Each member's row is then limited to their claude.ai chat activity in that project. Carlos cannot break the result down by team in the same request, because a `project_id` filter cannot be combined with `group_by[]` or with an `rbac_group_id` filter. He should also expect zeros in one place: every count in `chat_cowork_unified_metrics.sessions` is 0 on these rows, since sessions are not measured per project.